Glean, according to its Claude Marketplace listing, connects four things across an organization's systems: company knowledge, people, decisions and workflows. The stated aim of these connections is to give both employees and AI agents the context they need to get work done. Glean uses the term "context platform for enterprise AI" for this role.